Buying 2-4 weeks to investigate a demand, without conceding anything and without setting off the sender's deadline math, is the purpose of a holding letter. The cost is that the dispute itself stays unresolved. In Anthropic's claude-for-legal repository, the litigation-legal plugin's `/demand-received` skill, which triages inbound demand letters, lists this path as Option B, and its follow-up is to draft a short acknowledgment.